"Claude Platform on AWS - refresh credentials" is an option in Claude Code's `/login` command. It was added in version 2.1.186 (June 22, 2026). The option is conditional: `/login` offers it when `awsAuthRefresh` is configured, so a user who does not see it should check that configuration and the installed version.